**Payroll with no connection, or a blocked one**

Eli runs a small carpentry crew and has connected no payroll software. His neighbor Fatima, a florist, has Gusto connected, but something in her account stops the pay run from being set up through the connection. Both want to know what they end up with.

The payroll-prep skill in Anthropic's small-business plugin plans for both cases. When neither Gusto nor QuickBooks Payroll is connected, Claude produces a validated run sheet, the checked person-by-person listing of hours and pay, for manual entry. That is Eli's result.

Fatima's obstacles are what Gusto reports as payroll blockers. If they prevent staging through the connection, the outcome is the validated run sheet plus a plain-English list of the blockers. The skill tells Claude to say so without treating it as a failure.